**Making memory stores and the vault recognizable**

Memory stores in the Daily brief quickstart's `deployment.md` have to be listed as `- path: ./memory_store_x.yaml` entries. Using `memory_store_id: ./...` there leads to a plan of 3 resources where 5 are expected. The vault file has two requirements, namely version 2.0 or later of the `ant` CLI and this line in `vault.yaml`:

```yaml
type: vault
```

Without either one, the file's resource kind cannot be determined by `ant apply`, the command that reconciles the Claude Managed Agents resources.